A team at an outdoor gear company wants a shopping assistant that carries its own name and tone. The team does not use Claude Code and prefers to write the integration directly.

Claude for commerce, Anthropic's open-source blueprint for shopping and merchant agents, can be adapted by hand instead of through its Claude Code plugin. There are three steps:

1. Implement the shopping or merchant backend interface over your services. This interface is how the agent reaches your systems.
2. Switch off the systems you don't have with the configuration flags.
3. Set your brand name, assistant name, and voice.

The gear company needs a customer-facing agent, so it implements the shopping interface. The backend guide in the repository at github.com/anthropics/commerce-agents walks through identity and credentials, ordered flows, checkout hand-off, and products with options.